Dmitri, a lab technician, pulls large microscope photos into Claude Code through an MCP tool. He has been downloading each photo by hand so that Claude can crop a corner at full quality.

On Claude Code v2.1.283 or later, that download is unnecessary. When an MCP tool returns a PNG, JPEG, GIF, or WebP image, Claude Code writes the original bytes to a file in the session's `tool-results` directory under `~/.claude/projects/` and tells Claude the path. Dmitri can ask Claude to crop, convert, or reuse the full-resolution file, which it does with tools such as Bash.

This depends on session persistence. If he disables it with `--no-session-persistence` or `CLAUDE_CODE_SKIP_PROMPT_HISTORY`, Claude Code writes no image file. Claude then has only the inline copy, which may have been scaled down or compressed.